When automated safety monitoring flags messages, an organization's team reviews them through the Safety Cases API, and Claude Platform on AWS splits access to it across four IAM actions. Fetching cases with `GET /v1/compliance/review/cases` or `GET /v1/compliance/review/cases/{id}` calls for `RevealAccountComplianceReviewCases`. Notices at `GET /v1/compliance/review/notices` call for `RevealAccountComplianceReviewNotices`. A single item at `GET /v1/compliance/review/items/{id}` calls for `RevealAccountComplianceReviewItem`. Answering a case with `POST /v1/compliance/review/cases/{id}/respond` calls for `RespondToAccountComplianceReviewCase`.